So that a reviewer can see where each citation in a privacy gap analysis came from, the origin stays attached as a tag. User-supplied citations read `[user provided]` and web-search ones read `[web search — verify]`. Anything retrieved through a tool shows `[Westlaw]`, `[issuing authority site]` or the MCP tool's name. This tagging is required by reg-gap-analysis, a skill in the privacy-legal plugin of Anthropic's claude-for-legal repository.